**Planning a launch around customer-owned storage**

When a workspace is about to start handling traffic whose Sealed Safety Data must land in your own Amazon S3 bucket, connect the bucket to the workspace ahead of that traffic. Under Enterprise Frontier Safeguards (EFS), a beta feature, there is a gap between making the change and its taking effect. In that gap, Anthropic-managed storage might receive the Sealed Safety Data of a workspace that previously had no safety data bucket. The delay applies to selecting the bucket in the Claude Console and to the Admin API attach request.